**Q: Why does litigation-legal setup care whether I'm a lawyer? What does the answer change on the documents?**

It sets the work-product header. In the litigation-legal plugin from Anthropic's anthropics/claude-for-legal repository, the cold-start interview (the setup conversation) asks who will be using the plugin day to day. That answer feeds the header on every matter briefing, chronology, privilege log and demand draft. Outputs for lawyers get the privilege header. Outputs for non-lawyers get a different one, the "research notes, review with counsel" header. The lawyer option in that question covers attorneys, paralegals and legal ops working under attorney oversight.